Priya, a systems administrator at a publishing house, changed where Cowork activity gets sent, then asked an editor to keep working in a session that had been open since morning. Nothing showed up at the new address. The timing explains it: Cowork loads its monitoring settings when a session starts, so sessions that are already running can keep the old configuration.

Cowork monitoring exports events through OpenTelemetry and is available for Team and Enterprise plans. To configure and test it, Priya follows these steps:

1. Go to **Organization settings > Data and privacy**.
2. Under **Monitoring**, find the item for Cowork, such as **Cowork and Cowork in the cloud**.
3. Fill in the fields and save.
4. Have the editor start a new Cowork session.

Sessions on the editor's computer also need Claude desktop app version 1.1.4173 or later.